**`enduserAttribution` or `endUserAttribution` in Claude Desktop managed config? Does the case matter?**

It matters. The correct spelling is `endUserAttribution`, with a capital U. Claude Desktop v1.40609.0 (2026-08-27) deprecated the lowercase-u spelling `enduserAttribution`, which was accepted until October 7, 2026, 12:00 PM Pacific Time.

After the cut-off, a configuration with the old spelling has the key read as `false`, and end-user attribution stays off. If attribution is off although your configuration appears to enable it, compare the key name letter by letter and change it to `endUserAttribution`.